An `invalid_grant` response from `https://auth.claude.com/v1/oauth/token` during Linked billing (beta) linking has four possible causes: the redirect URI was wrong, the PKCE code verifier was wrong, the authorization code had expired, or the code had already been used. The first two causes also use up the code. Correcting the value and resending won't help then, and the customer has to go through approval again.